**Can I set effort and a task budget together, or does one replace the other? And where does each go?**

You can use both, as sibling keys in one `output_config` object. Effort controls how thoroughly Claude reasons about each step, whereas `task_budget` gives an advisory token allowance for the whole agentic loop. This Python example is for a client that compacts its own history:

```python
tokens_spent_so_far = 45000

output_config = {
    "effort": "high",
    "task_budget": {
        "type": "tokens",
        "total": 128000,
        "remaining": 128000 - tokens_spent_so_far,
    },
}
```

Your code maintains `tokens_spent_so_far` as the usage of messages that compaction removed from the history. Omit `remaining` if you resend the full history instead. Task budgets are in beta, so pass `betas=["task-budgets-2026-03-13"]` to `client.beta.messages.stream` with a supported model such as `claude-opus-5-6`.